Taking a feature out of the Model Context Protocol (MCP) is nearly impossible, according to MCP's design principles, because the protocol is so widely adopted. It is not ruled out entirely, though. In the cases where something is removed from MCP, the removal follows the process named Feature Lifecycle and Deprecation, which the "stability over velocity" principle points to.